One teardown script, two outcomes: at a dental supply distributor on Claude Enterprise, the script removes one sales workspace at once, while another comes back with a 409 about attached chats. The developer assumed all workspaces behave alike.

The Compliance API's Delete project endpoint treats the two project kinds differently, and the `is_coordinated` field identifies the kind. For a classic project (`false`), which bundles chats, the call is refused with 409 as long as any chat remains attached, so those chats must be deleted or moved out first. For a project in the new projects experience (`true`), the call takes the remote sessions, the attachments, and the memory Claude keeps for the project along with it, though some content can be left behind.

The script should branch on `is_coordinated`. It needs a Compliance Access Key with `delete:compliance_user_data`, and each successful delete is permanent.